Andrei is writing a viewer for scripted Claude Code sessions. He wants each delegated job to get a panel headed by the instructions it was given, followed by what it did, and he needs to know what will arrive without extra options.

In the `stream-json` output of `claude -p`, the first message from a forked skill (a skill that runs in a subagent), or from a foreground subagent other than a fork, is a `user` message. It contains the subagent's prompt or the skill's content, which suits Andrei's panel heading. After it, Claude Code by default emits the run's `tool_use` and `tool_result` blocks.

Versions matter for a forked skill that Claude starts with the Skill tool from the main conversation. Its `tool_use` and `tool_result` blocks need Claude Code v2.1.86 or later, and its first `user` message needs v2.1.265 or later.